To trim costs and prevent accidents, a developer at a weather-data company plans two edits to the Amazon S3 bucket used by its Claude workspace: lock objects against change, and move older files to an archive tier.

Each edit would break the bucket's standing with Enterprise Frontier Safeguards (EFS), the Claude Platform beta that uses it as customer-owned storage. Turning on S3 Object Lock causes the bucket to fail **Test setup** as well as Anthropic's daily check, which runs once a day on each bucket that a workspace uses or that shows as **Draining**. A new lifecycle rule that expires or archives objects causes the same two failures.

A single supported way to change the lifecycle rules exists, which is setting `ReviewExpiryDays`. The developer should drop both edits and exempt this bucket from any automation that would apply them.